**List Vaults (`GET /v1/vaults`)**

List Vaults is a beta endpoint of the Claude API. A client calls it with the HTTP method `GET` on the path `/v1/vaults`, and the response carries vaults as `BetaManagedAgentsVault` objects. The results are paginated, so one call returns one page of vaults along with a token for requesting the following page.

```bash
curl https://api.anthropic.com/v1/vaults \
    -H 'anthropic-version: 2026-10-21' \
    -H 'anthropic-beta: managed-agents-2026-04-01' \
    -H "Authorization: Bearer $ANTHROPIC_API_KEY"
```